An agent adds a tool to `tools` partway through a conversation on Claude Fable 5.2 and sends its earlier thinking blocks back. The Claude API responds with a 400 error saying `The block is bound to a different conversation`. An edit to the `system` prompt or to an earlier message ahead of a thinking block has the same result, and Claude Mythos 5.2 behaves alike. This 400 is one of the changes that can break code written for Claude Fable 5.1. The test that the request failed is called the prefix check.